**Q: I dialed effort down on a message early in the session and never set it at the request level. After compaction, what applies?**

The model's default. On-demand compaction on the Claude API (beta `compact-2026-09-04`) replaces the summarized messages with a `compaction` block, and a per-message effort level set inside those messages isn't carried into it. Until a later message sets a level, each turn runs at the request's top-level `output_config.effort`, or at the model's default when that field is unset, as in your case.

To get the lower level back, either set `output_config.effort` at the top level of your requests or set the level again on a later message.